In the complete parsing example of Anthropic's plugin-settings skill (plugin-dev toolkit for Claude Code), only the string field `mode` has its surrounding double quotes removed. The boolean `enabled` and the numeric `max_size` are read from the cached YAML frontmatter, `$FRONTMATTER`, without that step:

```bash
ENABLED=$(echo "$FRONTMATTER" | grep '^enabled:' | sed 's/enabled: *//')
MODE=$(echo "$FRONTMATTER" | grep '^mode:' | sed 's/mode: *//' | sed 's/^"\(.*\)"$/\1/')
MAX_SIZE=$(echo "$FRONTMATTER" | grep '^max_size:' | sed 's/max_size: *//')
```